Dynamic workflow runs in Claude Managed Agents (beta) are meant for multiagent work with many pieces. Typical cases include reviewing hundreds of documents, cross-checking many sources and repeating one step across many items. For work of that shape, a run does better than a roster, the list of agents that a coordinator agent can delegate to.